Bash commands in a Claude Desktop SSH session can stop asking for approval after a sandbox begins running on a host that had none running before. This happens outside Auto mode, and an ask rule covering all of Bash doesn't bring the prompt back for sandboxed commands. The cause is `sandbox.autoAllowBashIfSandboxed` set to `true` in a Claude Code user, project or local settings file on the host, a value that comes into effect once the sandbox starts.